**I assumed I had to pick between the prompt caching discount and the batch discount on Claude. Do they cancel each other out?**

They don't. Prompt caching multipliers stack with other pricing modifiers on the Claude API, so you don't have to choose.

The caching multipliers are the rates applied to a model's base input price: 1.25x for a 5-minute cache write, 2x for a 1-hour write, and a model-dependent 0.025x to 0.1x for a read. They combine with the Batch API discount, which takes 50 percent off input and output tokens for asynchronous processing.

Stacking also works upward. The data residency multiplier, 1.1x for US-only inference through `inference_geo: "us"` on Claude 4.6 and later models, applies together with the caching rates on cache writes and reads.